This `condition`, written in Common Expression Language (CEL), can go in a Workload Identity Federation rule on Claude Platform:

```text
claims.sub.startsWith("repo:acme-corp/") && claims.ref in ["refs/heads/main", "refs/heads/release"]
```

It evaluates to `true` only when the JWT's `sub` starts with `repo:acme-corp/` and its `ref` is one of the two listed values. The expression has a single variable available, `claims`, a map of the full decoded JWT claim set. Nested objects appear in it as nested maps.